Eval hill-climbing with `/claude-api hillclimb` carries a known risk of self-deception: tuning a Claude-powered app on the very cases that are used to score it. Hill-climbing means repeatedly running a fixed eval, reading failures and changing the codebase. Gains on cases that were read during those rounds belong to the process and do not count as the result. The workflow judges the outcome by the test-set delta, the change in test-set score from the starting point.